# Troubleshooting: web search or web fetch cannot reach a site in Claude Managed Agents

**Applies to:** Claude Managed Agents (beta) sessions that use the `web_search` or `web_fetch` tools.

**Symptom:** The agent does not retrieve a site you expected it to use, returns results for the wrong locale, or works from only part of a page.

**Look at the session first.** The Console session viewer shows what happened without any code. It displays the transcript, per-tool stats, cost and threads. Once you find the relevant tool call, share it with a deep link that uses `?event={event_id}`.

**Check the tool settings.** Both web tools are configured on their `configs` entry in the agent toolset. Match what you saw to a field:

| What you see | Field to inspect |
|---|---|
| The tool is never used | `enabled`, which switches it on or off |
| One site is out of reach | `allowed_domains` and `blocked_domains`, which restrict reachable sites |
| Search results suit another place | `user_location`, which localizes search |
| Fetched content is cut short | `max_content_tokens`, which caps fetched content |

**Check the environment.** The toolset is not the only place where access is limited. If the session's environment uses `limited` networking, its `allowed_hosts` list governs `web_search` and `web_fetch` as well. A domain listed in `allowed_domains` is therefore still subject to the environment's host list, so compare the two.

**Apply the fix.** Tools are a field of the agent, the persisted configuration that sessions reference, so a lasting `configs` correction is an agent update. A missing host is corrected in the environment's `allowed_hosts`.